A data team has a Python job that labels incoming support tickets. The job already uses Boto3, the AWS SDK for Python, and the team wants to add Claude without installing another client library.

Boto3 can call Claude on Amazon Bedrock directly. The team creates a client for the `bedrock-runtime` service and calls `invoke_model`. The model is passed as `modelId`, outside the body. The body is a JSON string holding `max_tokens`, `messages` and `anthropic_version`, which the caller sets itself.

```python
import boto3
import json

bedrock = boto3.client(service_name="bedrock-runtime")
body = json.dumps(
    {
        "max_tokens": 256,
        "messages": [{"role": "user", "content": "Label: my invoice is wrong"}],
        "anthropic_version": "bedrock-2023-05-31",
    }
)

response = bedrock.invoke_model(
    body=body, modelId="global.anthropic.claude-opus-5-6"
)

response_body = json.loads(response.get("body").read())
print(response_body.get("content"))
```

The reply's body is read and parsed as JSON, and the output is under `content`. Claude Opus 5.6 is a Covered Model, so its data retention requirement must be met before calling it.